**In the MCP Filesystems WG, who picks the technical design? The leads?**

Not by themselves. Technical design that falls inside the scope of the Model Context Protocol (MCP) Filesystems Working Group is settled by WG consensus, meaning agreement of the working group. The leads act autonomously on scheduling, proposal prioritization and, with documented rationale, triage and closure of in-scope SEPs (specification proposals). An in-scope design question, such as how two writers avoid a lost update on a resource, is one for consensus. Changing the MCP specification itself takes a further step, since spec changes also need Core Maintainer approval.